What a prospect might get from a proposed strategy is shown through three growth scenarios, labelled conservative, moderate and optimistic, plus a Monte Carlo simulation probability that their goals will be met. Max drawdown and volatility describe the risk. Prospects focused on retirement or income also see income projections, and when their current portfolio is known it is compared with the proposal. These items make up "Expected Outcomes" in the investment-proposal skill from Anthropic's GitHub repository anthropics/financial-services.